From a shell, one curl command fetches the allowed and blocked hosts of a Claude Tag Bundle:

```bash
curl https://api.anthropic.com/v1/organizations/claude_tag/bundles/$BUNDLE_ID/domains \
    -H 'anthropic-version: 2026-10-21' \
    -H 'anthropic-beta: experimental-claude-tag-2026-10-21' \
    -H "Authorization: Bearer $ANTHROPIC_API_KEY"
```

Three headers go with the URL: the version, the beta value, and `Authorization`, which carries the API key after the word `Bearer`. The Bundle's ID comes from the `BUNDLE_ID` shell variable. The command calls List Bundle Domains, which is in beta on the Claude API.